Trouble that originates with Anthropic can reach the Claude Enterprise Inference hooks **Recent errors** list under two labels. An internal failure, during which your AI security server typically receives no request, reads `DlpWebhookRelayError` · `relay_error` and never moves the enforcement circuit breaker closer to a trip. A network problem at Anthropic's end, however, may look like a connection fault on your side, appearing as `DlpWebhookTransportError` · `webhook_error`. An entry in the `webhook_error` category can therefore have a cause outside your server.